Amira books venues for an events agency. She once nearly signed an agreement that put no ceiling on what the agency could owe if something went wrong, and late-payment clauses matter a lot to her cash flow. She wants Claude to watch for both every time, even on days when she forgets to mention them.

Project instructions in Claude handle standing rules like these. A Claude Project lets a user upload context and set instructions that Claude follows in each project chat. Amira sets up a project for contract reviews and adds instructions such as:

```text
always flag unlimited liability clauses
prioritize payment terms in your analysis
```

From then on, she shares each venue agreement in a chat within that project, and Claude follows those instructions in the review. She can also upload her contract standards, deal-breakers and review criteria to the same project.